A compliance officer at a regional credit union keeps her regulatory work in four scattered places: a list of agencies she follows, a spreadsheet of policy shortfalls, old comparisons of rules against policies, and a calendar of comment deadlines. She wants to know what a single tool would actually keep for her.

The regulatory-legal plugin in Anthropic's claude-for-legal GitHub repository maintains four things. The first is a practice profile, which holds the watchlist of regulators, the materiality thresholds (what counts as important enough to flag), and the feed cadence. The other three are a gap tracker, a policy diff archive, and a comment-period calendar. The practice profile comes from the setup interview, which she starts with:

```
/regulatory-legal:cold-start-interview
```

When that interview begins, its skill has Claude describe these four records to her in its own words.